**Reply to a colleague who wants to put a pass-through proxy in front of the Claude API**

Hi Dana,

Your sketch gets the main point right. The credential lives on our server, and the web page talks only to us. A Claude API credential shouldn't ship in browser code, because anyone who uses the page can read it there.

My concern is the pass-through step, where the proxy adds our credential and forwards the browser's request otherwise untouched. Browsers attach an `Origin` header, and a forwarded request keeps it. The Claude API then handles our server's call as if it came from a browser, which has two consequences.

First, a browser call is a cross-origin (CORS) request, and the API accepts one only when it carries this header:

```
anthropic-dangerous-direct-browser-access: true
```

Second, adding that header might not help. Some organization and workspace settings, including legacy zero data retention (Legacy ZDR) and HIPAA readiness, block browser requests even when the header is present. A blocked call comes back as a 401 `authentication_error` with a message that begins `CORS requests are not allowed for this Organization`. The credential is valid in that case, and nothing in the Claude Console overrides the block.

Both the header rule and the block apply only to requests that include `Origin`. Server-side HTTP clients normally don't send it. So please have the back end read what it needs from the incoming call and create a new request to the Claude API. That avoids both problems, and we won't need the direct-browser header, which exists for cases where a key is exposed to everyone using the page.

Thanks,
Marco